A retail chain's developer built a filter for employee prompts to Claude. Out of REST habit, it answers `403` when a prompt breaks the rules. In testing, those prompts sometimes go through anyway.

The filter is an AI security server for Inference hooks, a Claude Enterprise feature, and an error status does not mean deny there. Anything other than HTTP 200 with a parseable verdict is a webhook failure. The organization's failure handling setting then decides whether the request is blocked or proceeds without inspection, and under **Allow the request** it proceeds. An `action` value other than `allow` or `deny`, such as `"block"`, is a webhook failure too.

The fix is to send HTTP 200 with the rejection in the body:

```json
{
  "action": "deny",
  "deny_reason": "This prompt breaks store policy."
}
```